At a regional bank's marketing department, a copywriter can open the mockups that a teammate sends and leave comments on them, yet he can't produce one himself in a conversation with Claude. His organization uses a Claude Enterprise plan and his member role is "Custom," meaning that custom roles determine which features he gets.

That pattern matches a member without the Design capability, which sits under Artifacts. Design lets members create designs with Claude Design in conversations and in the Artifacts tab. Members without it can still open, comment on, and use designs shared with them. To let him create designs, an Owner edits one of his custom roles in Organization settings > Roles and turns Design on. The feature must also be enabled at the organization level, because no custom role can grant a feature disabled there.